Marcus, a recruiter, was told by a colleague that she had sent him her interview-question workflow in Claude. He sees no difference in Claude's replies, and he also wants to reword two of her questions.

Both points follow from how shared skills and plugins work in a Claude Team or Enterprise organization. A shared item appears in the "Shared with you" section of the recipient's skills list and stays off until the recipient chooses to enable it. Marcus has to turn the skill on himself before he can use it.

Rewording is a different matter. Shared skills and plugins are view-only, so he can enable and use his colleague's skill but can't edit its contents. If he wants the questions changed, he can ask her, since a new version saved by the owner reaches recipients automatically at next use.